**When a Rivet receiver is not on the port the README suggests**

A module receiver in a Zoom Rivet sample may use `base+1`, or a port assigned per module, even though the commands in that sample's README imply just one port. The mismatch applies to some samples, not necessarily all of them. It was observed during sample validation and recorded as a warning by the Rivet SDK skill of the partner-built Zoom plugin for Claude.